Amara teaches secure coding workshops and has written a handout on a common mistake in Model Context Protocol (MCP) servers. She would like the advice to reach more people than her classes and to line up with what wider security organizations say.

The MCP Security Interest Group authors and reviews entries in the MCP Security Best Practices guidance. As part of that work it liaises with external bodies such as OWASP GenAI and CoSAI on MCP-specific content. Amara can bring her handout to the `#security-ig` channel on the MCP Contributors Discord, which is open to anyone, and suggest it as material for that guidance. One limit applies: step-by-step configuration for an individual host application or cloud platform counts as a product-specific hardening guide, which is outside the group's scope.